**Q: Checking something before I pitch this to my team: the Design plugin's accessibility skill looks at code as well as mockups, yes? And what do the research and handoff skills handle?**

Yes, it covers both. In the Design plugin from anthropics/knowledge-work-plugins, the `accessibility-review` skill audits designs and code for WCAG 2.1 AA compliance.

The `user-research` skill plans, conducts and synthesizes user research such as interviews, surveys and usability testing. The `design-handoff` skill creates comprehensive developer handoff documentation from designs. All three are skills, meaning domain knowledge that Claude uses automatically when relevant, as opposed to the plugin's slash commands such as `/accessibility`, `/research-synthesis` and `/handoff`, which are workflows you invoke explicitly.